Sessions, a standalone GET stream, server-sent requests and stream resumption are all absent from Model Context Protocol (MCP) Streamable HTTP revision 2026-07-28. They belong to an older shape of the transport, in which a server could hand out an `Mcp-Session-Id` that HTTP DELETE ended, and a client could use HTTP GET to open a Server-Sent Events (SSE) stream for server-initiated messages. JSON-RPC requests could travel from the server on SSE streams, and `Last-Event-ID` resumed a stream. That shape was used by protocol versions `2025-03-26` through `2025-11-25`.